**Keeping large files out of a plugin marketplace download**

A game studio's tools engineer keeps the team's Claude Code plugins in a repository that also stores big art files through Git LFS (Git Large File Storage). Whenever Claude Code cloned or updated the repository, those files came along, though the plugins never used them. He considered splitting the plugins into a separate repository just to avoid the downloads.

Claude Code 2.1.153 (May 28, 2026) added an option for this case. A plugin marketplace is a source that Claude Code installs plugins from, and marketplace sources of type `github` or `git` gained a `skipLfs` option. It skips Git LFS downloads during both clone and update. The engineer can turn on `skipLfs` for his marketplace source and leave the repository in one piece. The release named only the `github` and `git` source types.